Having already revoked a suspicious session's token, a security analyst at an online retailer wants to make sure the credential her runners share is useless to anyone who copied it. The retailer uses Claude Code self-hosted environments (public beta on Team and Enterprise plans), and that credential is the environment secret, which can register runners and pick up any queued session.

She needs an Owner to replace it. From the environment's **Configuration** tab, the Owner creates a new secret and revokes the old one; then the team rolls out the new secret.

She should warn developers about the disruption. Anthropic refuses every orchestrator and runner on the old secret, including on-demand runners started from its work orders. The runners exit, which interrupts the sessions they were running.